**Avoiding manual CSV stitching in a cross-platform ad analysis**

Matching ad spend to conversions across platforms does not require merging spreadsheets by hand when the analysis runs in Claude Cowork. Cowork can join spend to conversion itself when the Google Ads export, the Meta export and the GA4 export are all kept together. The shared location that makes this possible is the working folder, meaning the folder on the user's machine that Cowork has been pointed at.